How long an MCP server may take to start became something a Claude Code user could adjust on April 2, 2025. MCP stands for Model Context Protocol, an open standard, and the limit in question is the server startup timeout. Version 0.2.41 of Claude Code exposed that timeout through an environment variable, and the name of the variable is `MCP_TIMEOUT`.